**Q: Are `membership_admin` users exempt from forced sign-out in Claude Enterprise? Role updates on them return 400, so I'd guess so.**

They aren't exempt. Role changes through the Admin API do reject members who hold administrative roles, but the beta sign-out endpoint, `POST /v1/organizations/users/{user_id}/sign_out`, has a single protected role: the organization's primary owner.

A key with the `write:members` scope can sign out everyone else, which includes owners, members with the `membership_admin` role, and members whose custom roles include the permission to manage owners. Without a key, owners and the primary owner can do the same through **Sign out everywhere** on the Members page of claude.ai organization settings. An owner can't use that action on their own account and uses their account settings instead.